Nothing links back to the care sheets in an aquarium hobby app, even though Claude's answers clearly use them. The developer then switches references on for just the saltwater sheets, and the request fails.

Both symptoms come from how citations work on `search_result` blocks, the Messages API content type for passing your own documents with a source and title. Citations are disabled by default, so a block with no `citations` field is not cited. Each block opts in explicitly:

```json
{
  "type": "search_result",
  "source": "https://example.com/care/clownfish",
  "title": "Clownfish Care Sheet",
  "content": [{ "type": "text", "text": "Clownfish need a saltwater tank." }],
  "citations": { "enabled": true }
}
```

The setting is all-or-nothing for a request. Every search result must have citations enabled, or every one must have them disabled, and a mixture returns an error. The fix is to enable citations on freshwater and saltwater sheets alike. Search results are available on every Claude model.